An engineering lead at a logistics company prefers to build only on finished standards. Before her team lets Model Context Protocol (MCP) clients identify themselves with a web address, she wants to know how settled that idea is.

The feature is OAuth Client ID Metadata Documents: the `client_id` is an HTTPS URL that serves JSON metadata about the client. SEP-991, the MCP proposal created 2025-07-07, was candid about maturity. The underlying specification, draft-parecki-oauth-client-id-metadata-document-03, was still a draft. Bluesky had implemented it, but it was not ratified or widely adopted elsewhere, so it might change and might hold flaws or implementation challenges that had not yet surfaced.

MCP's stated intention was to align with later drafts and any final standard while minimizing breakage for existing implementations. Since SEP-991 is a historical record, the lead should take binding requirements from the current MCP specification and its changelog.